Tomasz is designing a database table for a publishing tool, and one column will hold references to skills on the Claude API. He has seen an ID like `skill_01JAbcdefghijklmnopqrstuvw` and plans a fixed-width column plus a regular expression that rejects anything shaped differently.

That plan is fragile. The Get Skill endpoint, `GET /v1/skills/{skill_id}`, has exactly one path parameter: `skill_id`, a string that uniquely identifies the skill. Anthropic warns that the format and length of these IDs may change over time. A column sized to today's length or a pattern built on today's prefix could reject a valid ID later.

Tomasz should store the value as a variable-length string, skip the pattern check, and pass the ID unchanged into the path when he retrieves the skill.